An organization that sets domain restrictions in the Claude Console bounds what individual Claude API requests can permit for web tools. Allowing a domain absent from the organization's allowed list triggers a validation error. Allowing one that the organization blocks brings a `400` error, which identifies the entries in conflict. In both cases the place to correct the request is its `allowed_domains` field, which has to stay within the organization-level settings.